After a version bump, a developer's trivia game backend sees extra code execution result blocks around Claude's online lookups. Her parser was written for plain search calls and results, and she wants that simpler behavior while staying on the newer version.

The extra blocks come from dynamic filtering. With `web_search_20260209` and later versions of the web search tool, Claude 4.6 and later models and Claude Mythos Preview can write and run code that filters results before they reach the context window. To turn this off in a Messages API request, set this property on the web search tool:

```json
"allowed_callers": ["direct"]
```

The setting also relates to data handling. Dynamic filtering is the reason that `web_search_20260209` and later versions are by default not eligible for Legacy ZDR, EFS ZDR, or HIPAA readiness, where ZDR stands for zero data retention.